To forecast runtime charges, the developer of a sports-scouting product runs a stopwatch on every agent thread and adds the readings. Four threads each analyze a different team during the same five minutes, and the spreadsheet records twenty.

Claude Managed Agents measures this differently. Runtime cost is priced on `active_seconds`, a figure in the `session.usage` event, and time during which several threads run concurrently is counted once. The five shared minutes therefore enter the session's figure a single time.

The forecast should take `active_seconds` from `session.usage`, which appears in the events list and on the session stream, or from the `usage` field of the session object, which holds the same totals. Each thread's own `usage` also has an `active_seconds` value, but adding those values would repeat the stopwatch's mistake whenever threads overlap.